ICD-10 Codes is a plugin listed in the Claude marketplace on claude.com. Its ICD-10 Codes Connector gives Claude access to two complete code sets: ICD-10-CM, which holds diagnosis codes, and ICD-10-PCS, which holds procedure codes. According to the listing, these code sets serve medical classification and billing. The listing's short summary reads "Access ICD-10-CM and ICD-10-PCS code sets".